# Decision guide: taking Claude from headquarters to country teams

This guide draws on the experience of Prosper Global, a global humanitarian organization, as its AI Solutions and Delivery Manager, Nayid Orozco, described it to Anthropic.

**Why move the work outward?** Country teams hold the deepest knowledge of the contexts they work in. Orozco said that giving them Claude lets them build on that knowledge and run their own analysis instead of waiting on the center. The result, in Orozco's account, is more direct program action and an approach to adaptive management that moves from top-down models toward locally led action. Prosper Global thinks this matters more than any single efficiency gain.

**Can a team without engineers take on technical work?** Prosper Global's JobTech Alliance team in Kenya did. Its members do not come from software engineering, and they built their own MCP server for querying a SQL database of a million rows, something Orozco said once called for dedicated engineering support.

**What does a field team in a new context need?** Prosper Global learned four lessons:

- So that staff are not rebuilding background every session, they need persistent context.
- For technical systems, they need version-aware accuracy.
- For remote districts, they need a low-bandwidth option.
- For onboarding, they need short practical training, not long sessions.

**Which tasks should come first?** Orozco's general advice to humanitarian organizations is to pick high-volume tasks or those with a high cognitive load, since value shows up fastest there.

**Where must a person stay involved?** A human belongs in the loop for anything affecting someone's safety or dignity.

**When should training be funded?** Orozco says early, along with shared prompts, because whether people love the tool or abandon it almost always comes down to someone having shown them how to use it well.